**Q: Aren't connector-researcher and connector-validator in DataHub Skills pretty much the same agent?**

No, they do different jobs. In the DataHub Skills plugin from the Claude marketplace, `connector-researcher` researches source systems for DataHub connector development. It gathers documentation, finds similar connectors, identifies entity mappings and assesses implementation complexity. The `connector-validator` agent deals with verification instead: it runs validation scripts that are provided to it, analyzes their output and reports the results for DataHub connector verification steps. Those steps include extraction verification, capability checks and code quality gates. One agent studies the system a connector targets, and the other reports on checks of the connector.